**The "Workflow keyword trigger" setting**

"Workflow keyword trigger" is a setting that Claude Code 2.1.157 added to `/config`. It let a user stop the word "workflow" in a prompt from triggering a dynamic workflow, the feature in which Claude orchestrates tens to hundreds of background agents. The same version changed the backspace key: pressed right after a workflow trigger keyword, it dismissed the workflow request, the same as alt+w, instead of deleting a character.